A holding company owns a fitness app, an equipment shop and a physiotherapy group, each a linked Claude Enterprise organization. Its developer hard-coded one storage lifetime for all staff Cowork history, and the numbers match only one of the three.

In the Compliance API, retention of captured local session content (conversations on users' machines) follows the organization that ran the session:

| Organization's setup | Content is stored for |
| --- | --- |
| No finite custom period | 6 years from capture |
| Finite custom conversation retention period, set for chats or for all data | That period, whether shorter or longer than 6 years |
| HIPAA readiness enabled | 30 days from capture, or the custom period if that is shorter |

With HIPAA readiness, the 6-year default does not apply. The developer should keep one lifetime per organization and match sessions to it through `organization_uuid`.